**Q: What are the steps to give @Claude a new GitHub repository?**

According to the `config-guide` skill of Anthropic's claude-tag-troubleshoot plugin, an admin does two required things and one optional thing, in this order:

1. Install the Claude GitHub App on the repository.
2. In admin settings, add the repo to an identity profile's repository permissions. This setting gives sessions the ability to read the repo, and optionally to write to it.
3. Optionally, add the repo to an agent scope's default sources, which makes it auto-clone into new sessions.

The third step comes only after the second, because a repo has to be permitted on an identity profile before it can be listed as a default source.